**AI diligence statements where no disclosure policy exists**

An AI diligence statement acknowledges AI's role in your work and your responsibility for the result. If your organization has no policy on AI disclosure, that is a good reason to start writing these statements now. Doing so establishes a personal standard of transparency, and your practice can inform the organizational policy when it arrives. Share your approach with your manager or team, since early adopters often end up shaping the norms.